A developer who wants to see how Claude can be given control of a web browser, with actions such as navigating, clicking, typing, scrolling and filling form inputs, can read all of them in one file. Each action is a method that uses the async API of Playwright, and the file is `browser_use_demo/tools/browser.py`. It belongs to the Browser Automation Demo (`browser-use-demo`) in the anthropics/claude-quickstarts GitHub repository.